**Decision Guide: Which Search Tool in the Slack Connector for Claude Fits the Request?**

The Slack connector, found in the Claude marketplace on claude.com, connects Claude to Slack so that Claude can fetch Slack data, send messages, and create canvases. This guide covers the fetching side. According to the marketplace listing, the connector can search and retrieve five kinds of things: messages, channels, threads, files, and users. The listing says that this access gives Claude the context to streamline the user's work.

Four of the connector's tools, the named operations that it offers to Claude, are search tools. Their names suggest how a request maps onto them.

- **Is the request about finding a person?** The tool named for users is `slack_search_users`.
- **Is it about finding a channel?** The matching name is `slack_search_channels`.
- **Should the search cover public content?** The tool named for that scope is `slack_search_public`.
- **Should it cover public and private content together?** The name that carries both scopes is `slack_search_public_and_private`.

The first two questions concern the kind of thing being sought, and the last two concern how far the search reaches. Users and channels each have a search tool named after them. Messages, threads, and files appear among the things that the listing says the connector can search and retrieve, but none of the four search tools carries those words in its name.